The general counsel of a growing software company fields a steady stream of nondisclosure agreements (NDAs) from the sales team. She wants AI help sorting them, but only if it follows her company's own positions and appetite for risk. Anthropic offers legal plugins for Claude, which combine tools, skills, and integrations to tune Claude to an industry. They are organized by practice area, and Anthropic lists plugins for contract review, NDA triage, compliance workflows, and more. All of them are configurable to an organization's playbook and risk tolerances. She would add the plugin for NDA triage and configure it to her company's playbook and the level of risk it accepts. A contract review plugin could be configured to that same playbook.